**I assumed all Claude Code login keys fall back to remote settings. Is that true for gateway sign-in and `allowedAdminConsoleOrgUUIDs`?**

No, those two cases have no fallback. On a machine with an MDM policy or managed settings file, Claude Code doesn't use a remote settings value of the gateway login keys for the gateway sign-in, and it ignores a remote value for `allowedAdminConsoleOrgUUIDs`. Remote settings are those delivered from claude.ai as server-managed settings or by a Claude apps gateway.

Set these keys in the MDM policy or managed settings file, and choose the MDM policy when a machine has both. The fallback you're thinking of covers `forceLoginOrgUUID` and `forceLoginMethod` set to `"claudeai"` or `"console"`, where the remote value applies if the policy or file omits the key.